**Any downside to leaving the PowerPoint Skill in a request that only crunches spreadsheet numbers?**

Yes. Including Agent Skills that a task doesn't use impacts performance, so a spreadsheet-only Claude API request should not carry the `pptx` Skill. Put several Skills in the `container` only when the work spans multiple document types or domains.

Combinations that make sense:

- Analyzing data in Excel, then creating a PowerPoint presentation
- Generating a report in Word, then exporting it to PDF
- Running custom domain logic from your own Skill alongside document generation

If your job grows to include slides built from the analysis, `xlsx` plus `pptx` becomes a good fit.